**`desktopHome`**

`desktopHome` is the key that controls Unified Claude (one **Claude** tab for chats and tasks) in Claude Desktop on third-party platforms (3P) when the deployment uses MDM or a bootstrap server.

* `standard`: Unified Claude is on. This value also turns it on in earlier app versions.
* `off`: the Claude tab is off.
* Unset: current versions read it as `standard` when they start.
* An unrecognized value, such as `Standard`: read as `off`.

```json
{
  "desktopHome": "standard"
}
```